Lucía, a data analyst, ships her Model Context Protocol (MCP) server as a PyPI package. She followed a walkthrough written for npm, has no `package.json` to edit, and now sees "Registry validation failed for package" when she runs `mcp-publisher publish`.

The MCP Registry (currently in preview) checks every package for an ownership-verification marker, and the marker depends on the package type. For PyPI, and equally for NuGet, it lives in the package README as an `mcp-name: <server-name>` line:

```text
mcp-name: io.github.my-username/weather
```

It may also be written as an HTML comment:

```html
<!-- mcp-name: io.github.my-username/weather -->
```

Lucía puts her own server name after `mcp-name:` and makes sure that the package's README includes it. A colleague publishing a NuGet package would check the same README marker on meeting this error. The `mcpName` property in `package.json` applies to npm packages.